A developer at a travel booking startup wants to page through her organization's Claude events from a scheduled job. She isn't sure what must be switched on first or which kind of credential to request.

Setup for the Claude Compliance API has two steps. First, the API is enabled for the organization. Then she creates either a Compliance Access Key, which has scoped permissions, or an Admin API key. Both types can retrieve, filter, and paginate the shared Activity Feed, the organization's list of events. The key needs the `read:compliance_activities` scope for `GET /v1/compliance/activities`, whose response contains `data`, `has_more`, `first_id`, and `last_id`.

A standalone Claude Console organization, one with no parent organization, uses Admin API keys. Claude Platform on AWS and Claude Models on Google Cloud (Anthropic managed) organizations don't create these keys and use the platform's credentials.